**Turning an internal token URL into one that Claude can use**

*Our metadata lists the token endpoint on an internal host, with the path `/oauth/token`. What do I give the Tunnel OAuth configuration form for our Claude Enterprise MCP tunnel?*

Replace the host and keep the path. Take the tunnel hostname of the authorization server's route and append the path unchanged from the metadata. For a route named `auth`, **Token endpoint** becomes `https://auth.abc123.tunnel.anthropic.com/oauth/token`.

One alternative exists: a public `https://` URL that Claude can reach, with the same scheme, host and port as **Authorization endpoint**. The token and registration fields accept only URLs on that origin or under `tunnel.anthropic.com`, because Claude sends the token exchange and the client credentials to them.